**Recipe: a reusable Go helper that allowlists MCP tools**

*Need.* A helpdesk application wants Claude to use a few tools from a remote MCP server, and the list differs by feature. The Claude API's MCP connector (beta) supports this through allowlist mode: tools are disabled by default and enabled one at a time.

*Helper.* In the Anthropic Go SDK, per-tool settings are stored in `BetaMCPToolsetParam.Configs`, a `map[string]anthropic.BetaMCPToolConfigParam` whose keys are MCP tool names. A map of that type can be filled from a list:

```go
func allowlist(server string, names ...string) anthropic.BetaToolUnionParam {
    configs := map[string]anthropic.BetaMCPToolConfigParam{}
    for _, name := range names {
        configs[name] = anthropic.BetaMCPToolConfigParam{Enabled: anthropic.Bool(true)}
    }
    return anthropic.BetaToolUnionParam{
        OfMCPToolset: &anthropic.BetaMCPToolsetParam{
            MCPServerName: server,
            DefaultConfig: anthropic.BetaMCPToolDefaultConfigParam{Enabled: anthropic.Bool(false)},
            Configs:       configs,
        },
    }
}
```

The `DefaultConfig` line is what makes the toolset an allowlist, because it turns off whatever the map does not turn on. Calling `allowlist("my-server", "search_tickets")` enables `search_tickets`.

*Use.* The helper returns a beta type because the whole request is made of beta types. Its result belongs in the `[]anthropic.BetaToolUnionParam` assigned to `Tools` on `anthropic.BetaMessageNewParams`. `Messages` is a `[]anthropic.BetaMessageParam`, filled with values such as `anthropic.NewBetaUserMessage(anthropic.NewBetaTextBlock("List my open tickets"))`. The request, sent with `client.Beta.Messages.New`, still needs an `MCPServers` entry with the same server name and the connector's `Betas` value.

*Reading the outcome.* A tool's result arrives in `response.Content` as an `anthropic.BetaMCPToolResultBlock`. For such a block `b`, the field `b.IsError` marks an error, and `b.JSON.Content.Raw()` yields the raw content.